Replace mode is one of two roles that the study-plan skill in Anthropic's claude-for-legal Law Student plugin can take for a student enrolled in a commercial prep course. The student stops following the course's day-by-day calendar, perhaps because its pacing doesn't work for their life. The skill then builds the entire plan itself, covering subjects, hours, phases and schedule.